A line cook named Abeni wants a week away for her brother's wedding. She is unsure how many days she has left, cannot remember how much she used in spring, and has an earlier request whose outcome she never saw.

All three questions fall to `time-off-skill`, the Time Off & Accruals skill in the UKG Anywhere plugin for Claude. It answers leave questions in UKG by checking balances and request status, and by reviewing accrual history, meaning how leave was earned or used. The skill also acts: it requests time off in UKG, submitting PTO (paid time off), vacation or sick requests. Abeni can check her balance, look back at her spring usage, see where the earlier request stands, and then submit the vacation request for the wedding week.